**What is "dynamic filtering" in Claude's web tools, in plain words?** I'm new here. I keep seeing the term next to `web_search_20260209`, and I can't tell what it does or why ZDR gets mentioned with it.

Dynamic filtering belongs to the `_20260209` and later versions of the web search and web fetch tools on the Claude API. These versions use code execution internally to apply filters against search results.

ZDR stands for Zero Data Retention, and the link is that internal step. Because dynamic filtering relies on code execution, the `_20260209` and later versions are not ZDR-eligible by default. The basic versions, `web_search_20250305` and `web_fetch_20250910`, are eligible.